Seeing how a piece of legal work comes together before adding one's own data and connectors is the purpose of a built-in starting example. Anthropic's changelog says that such an example appears when a user opens any of the interactive tools, known as artifacts, in the Claude for Legal gallery. Someone opening Matter board, for instance, starts from an example that can be adapted afterward.